A crop-advice app for farmers calls Claude Opus 4.6 through Claude Models on Google Cloud (Google managed). Its configuration has pointed at a single region's endpoint since launch. The developer wants Claude Opus 5.6 and plans to leave the endpoint setting alone.

That plan won't reach the model, because regional endpoints on Claude Models on Google Cloud (Google managed) don't serve Claude Opus 5.6. The app needs a global or multi-region endpoint, together with the model ID `claude-opus-5-6`.

This step applies to code migrating from Claude Opus 4.6, Claude Opus 4.5 or Claude Opus 4.1. For the crop-advice app, getting requests to Claude Opus 5.6 therefore means two configuration edits: the model ID, and the move from the regional endpoint to a global or multi-region one.